`org_taint_removed` is the Claude Compliance API activity type that records a compliance marker, known as a taint, being removed from an organization. It appears in the results of `GET /v1/compliance/activities` as an `OrgTaintRemoved` object. Its `taint` field, an optional string that can be null, is the marker that was removed, for example the HIPAA marker.